Hotels or flights from an inventory, and matching listings from a catalog, are results that come from the developer's own stock no matter how the request was phrased. Users of travel search describe trips freely, and users of a retail shopping assistant describe purchases freely. Claude Platform, which classifies offerings as promptable or non-promptable by what end customers can do, still counts the typical version of each as non-promptable. It names the reason "limited output".